For a service that keeps sending you bugs, stack traces, and review requests, a lesson learned on one fix is useful on the following one. In a Claude Code project (public beta on Pro, Max, Ultra, Team, and Enterprise plans), you drop each item into the same conversation and tell Claude to remember any pitfall you hit. What you ask it to remember is kept in project memory.